Where will your code run: on your own computer, in CI or on a server with an identity provider, inside an iOS or macOS app, or on a server without an identity provider? For a Claude Console (`platform.claude.com`) account or organization, those answers lead respectively to CLI sign-in, Workload Identity Federation, App Attest and a Developer API key. One of them is needed because the Claude API learns who is calling, whether a person or a service account, from the credential attached to each request.